Always validate critical information that comes from Claude, especially when the decision riding on it is high-stakes. The reason is that Claude, like other highly advanced language models, sometimes writes things that are false or that conflict with the material it was given. Careful prompting and verification steps make this much less frequent, yet they cannot prevent it entirely. This kind of incorrect or context-inconsistent output is what the term hallucination describes, and some risk of it remains after every mitigation has been applied.